Claude Fable 5.2 sits at the top of the current Claude lineup by base price, at $8 per million input tokens and $40 per million output tokens. Its context window is 1M tokens, and its max output on the synchronous Messages API is 128K tokens. Adaptive thinking, in which the model decides how much to think and effort steers it, is always on. Effort defaults to `high` on the Claude API, and the reliable knowledge cutoff is June 2026.